**`@agent/.claude/agents` in the Email Agent demo**

`@agent/.claude/agents` is the path reference that the Email Agent demo's `CLAUDE.md` project file uses to tell Claude where the project's subagents are kept. The demo is part of Anthropic's `claude-agent-sdk-demos` GitHub repository, and its README describes it as an email client powered by Claude and the Claude Code SDK, meant for local development only. The instruction in `email-agent/CLAUDE.md` reads:

```
- the subagents are in @agent/.claude/agents
```

The reference points to the directory `agent/.claude/agents`.